**One crashed session came back, the other did not**

Noor, a platform engineer, saw a Claude Code background session die unexpectedly and return by itself. Later she moved a conversation to the background with `←`, ended its process with `kill`, and waited for the same recovery. It never came.

The supervisor, the background service that runs each background session as its own process, treats these cases differently. When a session's process exits unexpectedly while the supervisor is running, the supervisor can restart it. When someone uses `kill` on a session backgrounded with `←` or `/background`, the supervisor doesn't restart it.

Noor restarts it herself. She opens agent view, selects the session's row and presses `Enter`:

```bash
claude agents
```

Agent view is in research preview, so the interface and shortcuts may change.